**I work on a small investment team and was curious about scale. Can BlueFlame AI's Claude-based tool handle more than a few companies at once, or is that still a job for a big tech department?**

It can handle far more than a few. Anthropic's case study of BlueFlame AI reports that the company used Claude to automate the comparison of hundreds of companies simultaneously. The same study says BlueFlame enabled small teams to carry out institutional-scale analysis, work that previously required large technical departments. BlueFlame's clients are lean investment teams, and the platform is meant to be used without in-house technical expertise.